**Our security team got into the Cyber Verification Program, but we call Claude from AWS. How would Anthropic even know that account is ours?**

It can't tell on its own, and linked cloud accounts on Claude Platform exist to close that gap. A linked cloud account is an AWS account, Google Cloud project, or Azure subscription that your organization has proved it administers. Once that proof is in place, your organization's Anthropic programs can apply there.

The Cyber Verification Program is one of the programs that give approved organizations more access. Your approval belongs to your Anthropic organization, while your calls come from a cloud account that Anthropic has no way to recognize as yours. Linking the AWS account connects the two.